**Union deserialization in Anthropic C# SDK 13.18.0**

Union types in the Anthropic C# SDK began reading their JSON the way models already did in version 13.18.0 (2026-12-07), which sped up deserialization. Reads through the client were unaffected. Two things changed for code that deserializes a union with its own `JsonSerializerOptions`. A custom `JsonConverter<JsonElement>` stopped being consulted for the union's value, and the setting below stopped rejecting a repeated property name inside the union:

```csharp
var options = new JsonSerializerOptions { AllowDuplicateProperties = false };
```